**Keeping the plan and tiers from drifting apart**

A teacher plan and its tier documents repeat much of the same material: the standard, tasks, exit ticket, vocabulary, sentence supports and misconceptions. So that the copies cannot drift apart, Anthropic's k12-lesson-differentiation skill stores each repeated item a single time, under a chosen key in the `shared` block of `differentiation.json`. A document that needs the item does not restate it. It includes a small block naming the key, whose type is `from_shared`:

```
{"type": "from_shared", "key": …}
```